**Q: So a while back a user profile got deleted and dropped off one of our Workspaces. I tried attaching a profile to that Workspace again through the Claude API and got `user_profile_cleared`. Should I just retry later?**

Retrying won't help. Update Workspace (`POST /v1/organizations/workspaces/{workspace_id}`) returns `user_profile_cleared` in `error.details.error_code`, with HTTP status 400, when an earlier delete of a user profile removed it from the Workspace. After that, a user profile can't be attached to that Workspace again, so setting `user_profile_id` on it is no longer an option.

The fix is to create a new Workspace for the user profile.